**EndConversation and the session lock in Claude Code**

EndConversation, the Claude Code tool that ends a session, locks an interactive session once Claude uses it. From then on, new prompts and most commands return this message:

```
Claude ended this conversation. Start a new session (or /clear) to continue.
```

Five commands still run in the locked session: `/clear`, `/resume`, `/help`, `/exit`, and `/feedback`.